**Q: How far back does C# SDK support go for the web fetch, text editor and code execution tools? I need the exact identifiers.**

It goes back to version 0.1.0 of the Anthropic C# SDK, released on 2025-10-27. That release added support for three tools:

- `text_editor_20250728`
- `web_fetch_20250910`
- `code-execution-2025-08-26`

The first two identifiers use underscores and a compact date, while the code execution one was listed with hyphens. Version 0.1.0 also added support for Search Result Content Blocks and for Documents in tool results. Version 12.0.0, released on 2025-12-10, listed all of these additions again, but 0.1.0 carried them first.